Whenever its exhibit-signage agent comes to rest, whether finished or out of allowance, an aquarium's PHP back office wants a single record of everything consumed so far.

The `session.usage` event in Claude Managed Agents (beta) supplies that record. It is a cumulative snapshot that appears in both the events list and the session stream. It carries token totals, `list_cost` (spend at public list rates), `active_seconds` (running time), `server_tool_use` request counts, and the session's `budget` if there is one. PHP and Java name the counts `serverToolUse`, while C# and Go use `ServerToolUse`. The session emits one immediately before it goes idle, whatever the stop reason, so a pause at `budget_reached` is always directly preceded by one. The back office can store the snapshot that arrives just before each `session.status_idle` event. Because the figures are cumulative, each snapshot replaces the previous one and is not added to it.